Hoping to save money, the developer of a job-board monitoring agent told Claude to read pages as text and rarely take pictures of them. Spending fell less than she expected, and she wants to know what else is being counted.

Her agent runs on the browser use tool, which follows standard tool use pricing. Screenshot and zoom images in tool results are billed as image input, so that part of her plan targeted a real cost. Text tool results returned to Claude consume tokens too. These include accessibility trees, page text, and console or network entries.

Companion tools are another place to look. Her agent calls a tool of her own that saves postings, and it has separate token costs. The same holds for the computer use tool, the bash tool and the text editor tool when they are used alongside browser use.